Claude in Chrome, the extension that lets Claude read and operate websites, answers a request to prepare for tomorrow by reviewing each meeting and returning a prep summary. The summary is organized by what needs attention. It can list external meetings that need prep, meetings with missing logistics along with suggested fixes, and meetings that are ready to go with no action needed.